**Q: After the rollback's done, is Claude Tag finished, or does it help with the actual fix?**

It keeps going. In the on-call workflow, once the on-call engineer has approved the rollback in the alert's thread, Claude Tag runs the runbook's rollback step and confirms the recovery. Later it posts the fix for the incident as a draft pull request, together with an incident summary page. The pull request is opened as a draft. This workflow assumes that Claude Tag is in your on-call channel with the code host connected, alongside monitoring and paging.